**What shape the output of an MCP task has**

A tool call that a server handles asynchronously ends with the same kind of output as an ordinary one: a `CallToolRequest` yields a `CallToolResult` structure. The general rule is that a task's final output follows the result type of the original request. That output sits in the `result` field of `CompletedTask`, the shape of a task whose status is `completed`. The rule is set by the Model Context Protocol (MCP) Tasks Extension proposal SEP-2663 (created 2026-04-27, Final), which does not reflect changes made after finalization and lists `tools/call` as the only method supporting tasks.